`claude-opus-4-8` is the model ID that selects Claude Opus 4.8. The same string works on five platforms: the Claude API, Microsoft Foundry, Claude Platform on AWS, Claude Models on Google Cloud (Google managed), and Claude Models on Google Cloud (Anthropic managed). Amazon Bedrock is the exception, since its IDs for this model carry a prefix.

```
claude-opus-4-8
```